**Names that resolve elsewhere and requests nobody intercepted**

Checking URL text tells you nothing about the address a hostname resolves to, and a driver's request hook misses part of the browser's traffic. For an agent built on the browser toolset, a beta class in Anthropic's TypeScript and Python SDKs, those are the weaknesses of the URL policy and of request interception respectively. Network-level rules on the browser's container handle both, and such rules are called an egress policy. Note where they are applied, since enforcement from outside the container doesn't see that container's loopback traffic.